**`Your organization allows SSH sessions only on Linux hosts it has set up for Claude.`**

This Claude Desktop message, `Your organization allows SSH sessions only on Linux hosts it has set up for Claude.`, is an SSH remote session error on devices that have `sshHostProgramsPreinstalled` on. The usual fix is for the user to connect to a Linux host where the administrator preinstalled the programs. If the host that produced the card already runs Linux, the administrator changes the SSH user's login shell from PowerShell to another shell.